A wine-club membership site has a callback handler that parses a submitted form, left over from another login provider, and a helper that sends its proof-of-possession string unhashed. The developer is checking both against Claude's login.

The discovery document for signing in with Claude (a Beta Service) leaves no options to weigh, since each relevant field has one value:

| Field | Value |
| --- | --- |
| `response_types_supported` | `code` |
| `response_modes_supported` | `query` |
| `code_challenge_methods_supported` | `S256` |

The wine club should ask for the `code` response type, rewrite the handler to read the response from the callback's query string, and switch the helper to the `S256` code challenge method. The same document, at `https://identity.anthropic.com/users/.well-known/openid-configuration`, sets `authorization_response_iss_parameter_supported` to `true`.